**Q: I figured the 1-hour prompt cache only makes sense when most turns involve a long wait. True for Claude Fable 5.1?**

The threshold Anthropic measured was far lower than "most." On its 20-issue triage job with Claude Fable 5.1, the 5-minute and 1-hour cache durations broke even when 3.1% of turns were paused. Below that share the 5-minute duration was the cheaper of the two, and above it the 1-hour duration was.

Keep the scope in mind: 3.1% came from one model and one workload, and it compares only those two durations. It says nothing about the third setting Anthropic tested, a 5-minute cache kept warm with keep-alive requests. Count the gaps between your own requests before choosing.